**Q: Does Claude for Manufacturing pick the winning supplier itself?**

No. The `supplier-quote-request` skill recommends but never awards. It draws candidates from your approved supplier list and drafts one email per supplier for your buyer to send. A tracker chases the suppliers who go quiet without ever closing the event on them. Each bid is read into one shape, with whatever it left out listed, and the skill produces a side-by-side comparison per quantity break along with its recommendation. Once your buyer decides, it records who decided and when, and the winning price flows into the quote as a sourced outside-processing line.